An entry in `allowed_hosts` does two things in a Claude Managed Agents environment with `limited` networking. It permits that host for the `web_search` and `web_fetch` tools, which run on Anthropic's servers, and it opens the same host to the sandbox itself. Adding `docs.example.com` so that `web_fetch` can read its pages therefore makes `docs.example.com` reachable from inside the sandbox too, even if only the web tool was meant to use it.